**What happened to server-initiated requests in MCP**

A Model Context Protocol (MCP) server written to send its own requests to the client has to change before it conforms to the 2026-07-28 specification, because server-initiated requests lost support in that version. The specification marked this as a breaking change. Their place was taken by a pattern that first appeared in 2026-07-28, in which the server answers the client's request by asking for more information and the client retries with it. That pattern is called Multi Round-Trip Requests (MRTR).